`STREAM_CLOSE_REQ` is message type 21 in Zoom RTMS, sent by the client to request a graceful stream shutdown, and the server responds with `STREAM_CLOSE_RESP`, type 22. `VIDEO_SUBSCRIPTION_REQ` is type 28, sent by the client to subscribe to or unsubscribe from one participant's video stream, and the server responds with `VIDEO_SUBSCRIPTION_RESP`, type 29. Both pairs belong to the `RTMS_MESSAGE_TYPE` enum in the RTMS data-types reference of the partner-built Zoom plugin for Claude.